**Q: I added `block_binding` to my Claude API `thinking` config and got a 400 ending in `block_binding: Extra inputs are not permitted`. So the API caught our history edits?**

No, that 400 says nothing about your history, and it doesn't mean the preserved-thinking check (the comparison of replayed thinking blocks against the earlier conversation) ran. Today it is what the Messages API returns when `thinking.block_binding` arrives without its beta header. Add the header and resend:

```http
anthropic-beta: thinking-binding-controls-2026-08-01
```

With the header present and a thinking type that allows the object, such as `adaptive` on Claude Fable 5.2, `block_binding` is accepted. Don't count the "Extra inputs" errors as conversation breaks.